# How to Plan Regional Endpoints for Claude Desktop on 3P

These steps apply to Claude Desktop on third-party (3P), the deployment mode that routes inference through an organization's own provider, when that provider is Google Cloud's Agent Platform or Amazon Bedrock.

**1. Map the data path.** Each inference request travels directly from the user's machine to the regional endpoint in the configuration. Conversation data has three possible destinations: that endpoint, local disk, and, if you configured one, your OpenTelemetry collector.

**2. Check model availability.** Google Cloud's Agent Platform and Amazon Bedrock each offer Claude models in the EU, UK, and Asia/Pacific regions. Your provider's model-availability documentation has the current list.

**3. Select the inference region.** The cloud region is the first factor in data residency. On Amazon Bedrock, the prefix of the inference profile counts alongside the region, so review the two together.

**4. Record where devices are.** Conversations are persisted on the user's device, which makes the physical location of that device the second factor.

**5. Record where SSH hosts are.** If you enable SSH remote sessions, Claude Code runs those sessions on a remote host. The host sends the session's inference requests and stores its conversation, so its physical location is the third factor.

**6. Build one MDM profile per geography.** An MDM configuration profile is how a device management tool such as Jamf or Intune delivers settings to the app. An organization that spans regions should deploy a distinct profile for each geography, so that each group of users sends inference requests to an endpoint in its own region. A company with offices in the UK and in Asia/Pacific would deploy two profiles with two different endpoints.